A developer helping the legal team launches their new assistant from inside a project folder, while the documents the lawyers want read are in Downloads. Will it reach them? The cold-start-interview skill in Anthropic's privacy-legal plugin (claude-for-legal repository) includes an install scope check. If Claude notices that the working directory is inside a project rather than the user's home directory, the skill tells it to warn once, before the orientation, that the plugin may be project-scoped and so able to read only files in that directory. Claude then asks the user to confirm before proceeding. One choice is to continue with project scope and move files into the folder. The other is to pause and reinstall user-scoped, following QUICKSTART.md, which suits documents kept in Downloads, Documents or Dropbox. When the working directory is the home directory, the check is skipped silently.